**Q: Just checking: when Claude Code switches models automatically because a message got flagged, my effort level stays where I set it, right?**

Right, as of Claude Code 2.1.287. That release changed automatic model switches after a flagged message so that they keep your current effort level. Before the change, the session took on the new model's default effort level instead.

Note the scope: the 2.1.287 entry covers the automatic switch that follows a flagged message, and it does not describe other kinds of model change. On 2.1.287 or later, you shouldn't need to reset the level with `/effort` just because that switch happened.